Before changing how mid-run comments reach a code-migration agent on Claude Haiku 5.5, a developer has a worry. Comments now go in as system messages, and she plans to send them as `text` blocks after the last `tool_result` in the `user` message. Will the new form cost the agent its earlier reasoning?

It will not. The Claude API's preserved-thinking check asks whether the conversation before a replayed `thinking` block is unchanged. A trailing `text` block and a mid-conversation system message are both append-only, so picking one over the other makes no difference to the check.

The choice rests on who is speaking. Claude Haiku 5.5 and Claude Sonnet 5.5 can ignore a system message placed right after a tool result, so user words take the `text` block, and harness notices take a separate system message after that `user` message.